# Where `permission_policy` Sits in Each Kind of Tool Entry

Agents in Claude Managed Agents (beta `managed-agents-2026-04-01`, raw HTTP) list their tools in the `tools` array of `POST /v1/agents`. A permission policy governs whether a tool call may need approval, and the code-reviewer configuration below sets it at two different depths.

```json
"tools": [
  {
    "type": "agent_toolset_20260401",
    "default_config": { "permission_policy": { "type": "auto" } },
    "configs": [
      { "name": "web_fetch", "enabled": false },
      { "name": "web_search", "enabled": false }
    ]
  },
  {
    "type": "custom",
    "name": "run_linter",
    "description": "Run the project linter on a file",
    "input_schema": {
      "type": "object",
      "properties": {
        "file_path": { "type": "string", "description": "Path to lint" }
      },
      "required": ["file_path"]
    },
    "permission_policy": { "type": "auto" }
  }
]
```

| Entry | Location of the policy |
|---|---|
| `agent_toolset_20260401` | nested inside `default_config` |
| `custom` (`run_linter`) | top level of the entry, beside `name` |

The toolset entry also uses `configs` to disable `web_fetch` and `web_search`. They stay off unless the job as described needs the web.

The custom entry is how a developer-defined tool, here a project linter, reaches the agent. Its `input_schema` describes an object through `properties` and `required`, and `file_path` is both the only property and a mandatory one.

With `auto`, a call can pause and wait for approval. Answer `deny` when nobody is watching the run, and never reply `allow` to every paused call.

The matching review session sets no policy of its own. It is created after the agent, through `POST /v1/sessions`, with `"agent": {"type": "agent", "id": "agent_abc123", "version": 1}`, `"environment_id": "env_abc123"`, `"async_tools": {"type": "enabled"}`, `"title": "Code review session"` and a `resources` entry that mounts the GitHub repo.